# Worked example: invites and users in a Go admin tool

An administrator is writing a small Go command with the Anthropic Go SDK (anthropic-sdk-go) that handles the people in an organization. Two services are involved. `client.Organization.Invites` works with invites, typed `anthropic.OrganizationInvite`, and `client.Organization.Users` works with users, typed `anthropic.OrganizationUser`. Below, `client` is an SDK client, `ctx` is a `context.Context`, and the IDs are strings. Each group of calls stands for one subcommand, with error handling omitted.

```go
// Invite subcommands
var newInvite anthropic.OrganizationInviteNewParams // filled in by the tool
created, err := client.Organization.Invites.New(ctx, newInvite)
invite, err := client.Organization.Invites.Get(ctx, inviteID)
invites, err := client.Organization.Invites.List(ctx, anthropic.OrganizationInviteListParams{})
deleted, err := client.Organization.Invites.Delete(ctx, inviteID)

// User subcommands
var change anthropic.OrganizationUserUpdateParams // filled in by the tool
user, err := client.Organization.Users.Get(ctx, userID)
updated, err := client.Organization.Users.Update(ctx, userID, change)
users, err := client.Organization.Users.List(ctx, anthropic.OrganizationUserListParams{})
removed, err := client.Organization.Users.Remove(ctx, userID)
```

On the invite side, `created` comes from POST /v1/organizations/invites and `invite` from GET /v1/organizations/invites/{invite_id}; both variables hold `*anthropic.OrganizationInvite`. The listing sends GET /v1/organizations/invites, so `invites` is a `*pagination.Page[anthropic.OrganizationInvite]`. Deleting sends DELETE /v1/organizations/invites/{invite_id}, and `deleted` has its own type, `*anthropic.OrganizationInviteDeleteResponse`.

For users, `Get` and `Update` share the path /v1/organizations/users/{user_id}. The first uses GET and the second POST, and `user` and `updated` are each `*anthropic.OrganizationUser`. The `users` variable is a `*pagination.Page[anthropic.OrganizationUser]` from GET /v1/organizations/users. `Remove` sends DELETE /v1/organizations/users/{user_id} and fills `removed` with `*anthropic.OrganizationUserRemoveResponse`.

The method names differ where the tool takes something away: an invite is deleted with `Delete` and a user is removed with `Remove`, although both send an HTTP DELETE and need only the context and an ID.